**Which tools can an agent use with Claude on Agent Platform?**

Planning an agent on Claude Models on Google Cloud (Google managed) involves checking which tools the platform supports. For web search, the web search tool is available, although web fetch is not. Browser use and computer use each have a supported tool. The bash tool, text editor tool and memory tool are available too. All six fall under the tool use feature, which the Google-managed offering supports.